**Hebbia: a financial services AI platform built on Claude**

Hebbia is an AI platform for financial services. Teams in banking, investing, and advisory use it to research, to run diligence, and to build the work they deliver. It appears on the Claude Marketplace labeled "Powered by Claude", under the tagline "Make every deal and investment decision with everything your firm knows."

Claude powers the platform's analysis. Hebbia's Marketplace listing says this lets a team work through large volumes of documents and data quickly and carefully, and that everything stays grounded in the firm's own data, documents, and knowledge.

Two of Hebbia's listed capabilities relate to that grounding. The first, the knowledge graph, connects a firm's data, both structured and unstructured. The data types named for it are CRM, portfolio, financials, filings, and documents. On the breadth of these connections, the listing makes a competitive claim: that Hebbia has the largest set of financial data integrations on the market.

The second capability, called "Sources and audit", concerns what comes out of the platform. According to the listing, every answer Hebbia gives traces to its exact source. The stated purpose is that the work holds up in front of clients and committees.

Taken in order, the knowledge graph connects the firm's information, Claude powers the analysis, and source tracing ties each answer back to where it came from.